**Q: If I kill a backgrounded Claude Code session's process from outside Claude Code, won't it just respawn? That's what used to happen to me.**

Claude Code v2.1.211 changed that for sessions you backgrounded with the `←` key or the `/background` command. Ending such a session's process from outside Claude Code marked the session as stopped. Previously the supervisor, the part of Claude Code that restarts background session processes, brought it back.

The same release honored a stop that was already recorded on disk, with one exception: the recorded stop was not honored while a reply you had sent was still waiting to be delivered. You can check a session's state in agent view, the research-preview screen opened with `claude agents`.